**In my desktop app, who generates the PKCE verifier for Sign in with Claude, and can I use a pushed authorization request? We're a confidential client.**

The app does. To finish the sign-in on the device that started it, the app creates and stores `state`, `nonce` and the code verifier, then opens the authorization URL in a browser. It also receives the callback and checks `state` and `iss` (the issuer, `https://identity.anthropic.com/users`) itself.

A pushed authorization request sends the values to `auth.claude.com` ahead of the redirect. For a confidential client it needs the client assertion, a short-lived JWT that your app doesn't hold, so put the values in the URL instead. Sign in with Claude is in beta.